Before installing anything, a retired teacher who tutors at a community centre likes to know exactly what is in the package. He is preparing phone lessons for people his own age and has come across Senior Digital Skills Class, a plugin in the Claude marketplace by Lex from SigmaStudioz. The "What's included" part of the listing shows a single item, labelled as a skill and named `senior-digital-skills`. Its description says that it is for planning, funding, running and measuring a hands-on digital-skills class for older adults. The topics it names include phone basics, QR-code menus, parking and transit apps, wallet passes and tickets, store and restaurant apps, and video calls. With only one listed component to review, he checks those topics against his lesson ideas and then uses "Add to Claude".